Surviving a restart without losing track of pending tool calls requires a Claude Managed Agents (beta) client to treat the session's events as its record of state. The price is repetition, since a tool cut off by a crash is executed a second time and has to tolerate that. This design matters for clients serving real users where calls may wait for approval or exceed 325 seconds. The TypeScript pattern that implements it, using `@anthropic-ai/sdk`, is the reference custom tool loop.